**Q: An Owner who generated both tokens for our Claude Enterprise MCP tunnel has resigned. Same cleanup for each token, or different?**

Different, and both need action, since a tunnel token stays valid after the person who created or deployed it leaves.

For the connect token, which `tunnel-client` uses to open connections to Anthropic, replace any that this person handled.

For the setup token, have an Owner (a member with the Owner or Primary Owner role) revoke it, and then check the tunnel's certificate authorities (CAs). The setup token is the credential used to add a CA to the tunnel, and Anthropic verifies the proxy's certificate against such a CA.